A lawyer, not the assistant, decides whether to accept lower-confidence sources. So when the configured legal research tool turns up little or nothing on a regulatory floor in a Data Processing Agreement review, Claude is instructed to report the results, halt, and ask before using web search or model knowledge. The lawyer picks among four paths: a broader query, another research tool, a web search whose results carry the tag `[web search — verify]`, or marking the point unverified and stopping. The dpa-review skill in the privacy-legal plugin of Anthropic's claude-for-legal GitHub repository calls this rule "No silent supplement."